**Designing an outage fallback for Claude Fable 5.2. Is there any earlier model I can pick that still uses its thinking?**

There isn't. No model released earlier reads `thinking` blocks from Claude Fable 5.2 or Claude Mythos 5.2, so falling back to Claude Fable 5.1, Claude Opus 5.5 or a refusal-fallback model is a downgrade. The blocks are dropped for that request with reason `model_binding_mismatch`, and the response is a 200 in both `prefix_mismatch_behavior` modes, `"error"` and `"drop_block"`.

On 2026-11-25 on the Claude API, Claude Fable 5.1, Opus 5.5, Sonnet 5.5, Haiku 5.5 and Opus 5 were each observed dropping Claude Fable 5.2's blocks. The fallback will answer, but without that reasoning.